**How many tools does MyGeotab MCP expose, and are they all tied to one topic like reports or faults?**

The Claude marketplace listing for MyGeotab MCP, a plugin that brings live fleet data from MyGeotab into Claude, shows 24 tools. Many of them are named for a particular subject, such as `GetReportData` or `DismissFaults`, but several have names that point to no single fleet topic. Those include `Add`, `Get`, `GetCountOf`, `GetEntity`, `ListEntities`, `AskDataAgent` and `GetSkill`. The list is alphabetical, beginning with `Add` and `AskDataAgent` and ending with `GetSkill` and `ListEntities`. The listing gives each of the 24 tools by name only.